**Same-namespace pods lose their default allowance**

With the egress policy enabled in a Helm-deployed Claude Enterprise MCP tunnel, MCP servers running as pods in the release's namespace can be covered by a default rule that allows all of them. That rule lasts only until the server list gets its first entry. Anyone adding a route in this setup must list the new server, and, if the list was empty, the existing servers as well. The list is the top-level chart value `networkPolicy.egress.mcpServers`.